Some older sessions can be deleted without ever having appeared in a pre-delete export. This happens with projects in claude.ai's new projects experience, which hold remote sessions instead of chats: the Compliance API can omit older sessions when it lists a project's sessions, yet removing the project can still take them. A Claude Enterprise team that exports whatever must be kept should draw on the sessions, the project's attachments and the project owner's chats. All three exports come before the call to Delete project, whose successful result cannot be reversed.